Law students who want case briefs and outlines in their own format have two commands in the law-student plugin of Anthropic's Claude for Legal. Briefing a case in a preferred format is done by `/law-student:case-brief`, while building or extending an outline falls to `/law-student:outline-builder`. Questions about classes, bar and learning style come first, in the about-you interview that opens the plugin, `/law-student:cold-start-interview`.